# How to Fill In the Valuation & Estimates Pages

These steps follow pages 8-10 of the earnings update report template in the earnings-analysis skill, part of the earnings-reviewer plugin in Anthropic's financial-services repository. The repository describes its output as draft analyst work product for review by a qualified professional, not investment advice.

**Step 1: Update the DCF.** Begin the one- to two-page Updated Valuation with the discounted cash flow inputs. Growth and EBIT margin show old and new values, while terminal growth and WACC (weighted average cost of capital) are marked unchanged in the template:

```
Updated DCF inputs based on Q[X] results:
- Revenue growth FY24E: X.X% → X.X% (raised/lowered)
- EBIT margin FY24E: XX.X% → XX.X%
- Terminal growth: X.X% (unchanged)
- WACC: X.X% (unchanged)

Updated DCF fair value: $XXX (prior: $XXX)
```

**Step 2: Compare with peers.** State the company's next-twelve-months (NTM) P/E against the peer median, then give the rationale for a premium, discount or inline valuation.

**Step 3: Explain the price target.** Give the new and prior target and the percentage weight on each method:

```
Our $XXX price target (prior: $XXX) is based on:
- XX% DCF
- XX% NTM P/E of XX.Xx (vs. peers at XX.Xx)
- XX% EV/EBITDA

Implied upside: +XX% from current price of $XXX
```

**Step 4: Lay out the estimates.** Cover at least the current year and the next. The current year gets old, new and change columns; the next year gets the new estimate. Rows run from revenue and its segments through gross profit, EBITDA and operating income with their margins, net income, adjusted and GAAP EPS, and finally P/E and EV/EBITDA.

**Step 5: Embed one or two charts.** Chart 9 shows P/E or EV/EBITDA bands, and Chart 10 walks the price target from old to new.